# Interface copy guide: what to tell users for each event

These rules pair events from Claude Managed Agents (beta) with honest on-screen wording.

| Event | Suggested text | Reason |
| --- | --- | --- |
| `session.status_running` | "Working" | The agent is actively processing. |
| `agent.thinking` | "Thinking" | It is a progress signal for extended thinking and contains no thinking content. |
| `agent.message` | The content blocks themselves | This is the agent's response. |
| `agent.thread_context_compacted` | "Earlier history was compacted" | History was compacted to fit the context window. |
| `session.status_idle` | "Waiting for input" | The task is finished, and `stop_reason` says why the agent stopped. |

Offer no "show reasoning" control on `agent.thinking`, since there is nothing inside it to reveal.

**Withheld content.** A message may contain the block `{"type": "redacted"}`, a placeholder for content that Anthropic model policy withheld. Write "Content withheld" and add no details, because the block has no other fields to draw on. It occurs only in content emitted by the platform.

**Thread activity.** `session.thread_status_running` marks a thread beginning to execute, and every session emits it for its primary thread. `session.thread_status_idle` marks a thread awaiting input and also includes `stop_reason`. In a multiagent session, where several agents work in separate threads, child-thread transitions are cross-posted to the primary stream. Text for thread events should therefore speak about a thread, not the whole session.

**Messages between agents.** On the primary stream, label `agent.thread_message_sent` as "Sent to another agent", since it is a task or follow-up from the session's agent. Label `agent.thread_message_received` as "From another agent", since it is a report or question addressed to the session's agent.